What can an integration count on finding for each recommended setting or practice that claude.ai Security posture evaluates? A display name is always defined, and so is an identifier that does not vary between organizations. The recommended value (`desired_state`) and the current value (`current_value`) are not guaranteed, and the information-only kind lacks a recommended value. The item carrying these properties, single sign-on for example, is called a control.